**Q: Our cluster has no Docker. How do I run nf-core there?**

Use Singularity in place of Docker. For high-performance computing (HPC) systems without Docker, the nextflow-development skill's troubleshooting reference, in the bio-research plugin of Anthropic's knowledge-work-plugins repository, gives this command, where `<pipeline>` stands for the pipeline's name and the dots for the remaining arguments:

```bash
nextflow run nf-core/<pipeline> -profile singularity ...
```

If Singularity cache issues come up, the same reference fixes them by setting the `NXF_SINGULARITY_CACHEDIR` environment variable to a directory under your home folder and then creating that directory:

```bash
export NXF_SINGULARITY_CACHEDIR="$HOME/.singularity/cache"
mkdir -p $NXF_SINGULARITY_CACHEDIR
```